**The MCP tunnel as a route to private servers**

An MCP tunnel on Claude Platform (research preview) links a workspace to Model Context Protocol (MCP) servers that run inside your private network. Claude Managed Agents and the Messages API can both use those servers, provided the tunnel is active. Active has two parts: the tunnel holds an active CA certificate, and its tunnel stack (cloudflared plus the proxy, running in your network) is connected. A tunnel made through the Claude Console does not become a connector in claude.ai.